On a Claude Enterprise plan, an Owner has to act before members can use the beta templates for designs, decks, and documents, since each stays off until an Owner turns it on. Pro, Max, Ultra, and Team plans need no such step because the templates start switched on there. These defaults apply to the Design, Slides, and Docs templates that Anthropic announced on September 16, 2026.